Prompt review is a recommended step in a migration to Claude Opus 5.6. Measured against Claude Opus 5.5, the model writes more concisely, can read more on research tasks, and can start calling tools before it states a plan. The Prompting Claude Opus 5.6 guidance explains how to steer these behaviors. Applications coming from Claude Opus 5, Opus 4.8, 4.7, 4.6, 4.5, 4.1, or Claude Sonnet 5 have a further task: checking instructions tuned for the current model against Prompting Claude Opus 5.5.